Sachi Shenoy, Chief Data Officer of the community lender Pacific Community Ventures (PCV), told Anthropic in June 2026 that PCV had been developing a predictive financial model with AI. The model is meant to augment the decisions of PCV's underwriters, in her words "so we can get capital to the small business owners who need it faster." Shenoy added that AI also supports PCV's impact measurement and management work.